**Avoiding repeat downloads of MCP skill files**

A host that has already fetched and verified a skill file need not ask the MCP server for it again, provided the stored file's SHA-256 digest equals the one in the skill's current entry. A differing digest forces a new fetch. The stored bytes deserve trust only to the extent that the host is sure nothing altered them after they were verified. This digest-validated caching is a SHOULD-level recommendation of SEP-2640, the Skills Extension proposal for the Model Context Protocol (created 2026-04-23, Final).